# Decision guide: where to start when rebuilding a Claude for M365 session

Claude for M365 covers Claude for Excel, PowerPoint, Word, and Outlook. When it reports to a custom OpenTelemetry collector, every user turn produces a trace whose root span, `agent.query`, carries the prompt. Rebuilding a session always begins by selecting the right root spans, and the filter depends on your deployment.

**Are you a Claude Enterprise organization?** Combine a user attribute with the session attribute. Filter `agent.query` by `user.email` or `user.account_uuid` and by `session.id`, put the results in timestamp order, and read `user.message` and `document.url` turn by turn.

**Do you run a direct-provider deployment on Amazon Bedrock, Google Cloud Vertex AI, Microsoft Foundry, or an LLM gateway?** Start from `session.id` alone, which isolates a single session. `document.url` tells you which file it concerned.

After that choice the two paths merge: take each turn's trace ID and follow it to the `agent.tool_execution` spans, which record tool calls.

Two further questions decide whether the spans can answer what you want to know.

**Was the task pane closed or reloaded in the middle of a turn?** Look for an `agent.query` span with an error status, which usually arrives. Because delivery at that moment is best effort, it sometimes does not. A filter on root spans then misses the turn, the prompt is unavailable, and the remaining spans name a parent that is absent.

**Do you need the choices a user made when Claude asked for clarification?** The spans cannot supply them. Clarifying questions with answer choices are left out, and so are the user's answers.